A bike-rental company extends its summer schedule, and Marta, its part-time developer, needs to check when the bookings line is currently staffed and then change those times from a script.

The Zoom Contact Center API exposes a queue's operating hours on one path with two methods. GET reads them and PATCH updates them:

```
GET   /contact_center/queues/{queueId}/operating_hours  getAQueueOperatingHours
PATCH /contact_center/queues/{queueId}/operating_hours  QueueOperatingHoursUpdate
```

Marta substitutes the bookings queue's ID for `{queueId}`, reads the present values with `getAQueueOperatingHours`, and sends her change through `QueueOperatingHoursUpdate`. The two operation IDs differ in capitalization: the first begins with a lowercase letter and the second with an uppercase one. The Contact Center reference in the Zoom plugin of anthropics/knowledge-work-plugins lists both under the Queues tag, relative to the base URL `https://api.zoom.us/v2`.